**Q: I heard RingCentral Phone for Claude isn't an admin product. Does its tool list still have tools named for account info, sites or answering rules?**

Yes, it lists several. The RingCentral Phone tool list on the Claude marketplace includes two account information tools, `platform_get_account_info_v2` and `platform_read_account_info`. It also names `platform_list_administered_sites`, `platform_list_answering_rules` and `platform_list_extension_phone_numbers`. These five are part of the 24 tools on the listing. What you heard is also correct: the same listing says RingCentral Phone is focused on personal communication workflows, not account administration, provisioning, or team-wide system management, and that it is designed for individual users.